Customer-managed encryption keys (CMEK) have a limited exception: Anthropic may preserve specific records outside your key, under Anthropic-managed encryption, in three narrow cases. One is where Anthropic is required by law to retain records. Another is exigent risk of serious harm. The third is violations of Section D.4 of Anthropic's Commercial Terms of Service, or of equivalent terms in a customer's other applicable agreement with Anthropic.